**Q: What happens in privacy-legal's DSAR skill when the legal research tool finds almost nothing?**

A rule called "No silent supplement" applies. In the dsar-response skill of Anthropic's claude-for-legal repository, if the configured legal research tool returns few or no results on a jurisdiction's rights, exemptions or deadlines, Claude is told to report what was found and stop. It is not to fill the gap from web search or model knowledge without asking.

The user is offered four options: broaden the search query, try a different research tool, search the web, or flag as unverified and stop. Web results get tagged `[web search — verify]` and should be checked against a primary source before anyone relies on them. A lawyer decides whether to accept lower-confidence sources.